**Same retention on Google Cloud as on Claude Platform?**

*I set up Enterprise Frontier Safeguards on Claude Platform before. Now I'm doing it on Claude Models on Google Cloud (Anthropic managed). Should I expect a different lifetime for the encrypted prompts and responses?*

No, the figure matches. On Claude Models on Google Cloud (Anthropic managed), Enterprise Frontier Safeguards (EFS) keeps Sealed Safety Data in your bucket for up to 28 days after you send the request, and that time is called the retention period. Claude Platform uses the same limit of up to 28 days. Sealed Safety Data covers prompts, responses, and model reasoning, encrypted in Anthropic's format, and EFS requires you to store it in a bucket in your own cloud account. EFS is a beta feature.